**Q: Our latest Plugin release has a bug. My plan is to roll back with the Claude Platform Organization API, then upload a fix and let it go live automatically like before. That works, right?**

The rollback works, but the automatic part does not. Update Plugin changes which stored version of an organization-owned Plugin is served to members, for example an earlier one:

```
POST /v1/organizations/plugins/{plugin_id}
```

Calling it pins the served version. After that, later uploads through this API are stored but no longer change what is served, so uploading your fix will not put it in front of members. Pinning cannot currently be undone, either through the API or in claude.ai.